ANCOVA (analysis of covariance) is the procedure that Anthropic's clinical-trial-protocol skill, in the anthropics/healthcare repository, specifies for a continuous primary efficacy endpoint. The model takes this form:

`Y = Treatment + Baseline_Value + Age + Sex + [Stratification_Factors] + Error`

The bracketed term is a placeholder for the trial's stratification factors. Reported results are least squares means, the treatment effect as a difference, the 95% confidence interval, a two-sided p-value and the effect size.